**Why do three different `anthropic-efs-transcripts...` strings show up inside one IAM role?**

*I'm new to this and expected one name per role.*

Those strings are source identities, labels for the job that an Anthropic session is doing. In a customer-held Amazon S3 bucket for Claude Platform's Enterprise Frontier Safeguards (EFS), the role `anthropic-efs-${RoleDigest}-transcripts` checks `aws:SourceIdentity` in each S3 statement:

| Source identity | What it may do | Where |
|---|---|---|
| `anthropic-efs-transcripts` | Write | `transcripts/*` |
| `anthropic-efs-transcripts-removal` | List and permanently delete versions | `transcripts/*` |
| `anthropic-efs-transcripts-check` | Write, list and remove its probe | `transcripts/test-setup/*` only |

A writing session therefore cannot delete, and a removal session cannot write. The check identity has all three kinds of action, but only for the probe object that it uses to test the setup.